**Can I repoint a Google Cloud external key before any workspace uses it?**

*I registered a Google Cloud key as an external key and picked the wrong key name. Nothing is attached to it yet, so I figured provider settings are still open for editing. Correct?*

That reasoning doesn't apply to these two settings. With the Claude API's Update External Key endpoint (`POST /v1/organizations/external_keys/{external_key_id}`), the general rule is that `geo` and `provider_config` lock once a workspace references the config. Google Cloud keys carry a stricter rule on top of it: the key's provider and its `key_name` cannot be changed at all. It makes no difference whether a workspace references the config, so an unattached Google Cloud key is just as fixed on those two points. You can still edit its `display_name`.